Dmitri writes a shared client library that several teams at a logistics firm use, each with a different model. He would like declined requests to be retried on a substitute, but he doesn't want to pick and maintain a backup list for every model.

The Claude API's beta Messages API lets him leave that choice to the server. The `fallbacks` parameter of a `/v1/messages` request controls server-side retry when the requested model declines for policy reasons, and it accepts a string in place of a list:

```json
"fallbacks": "default"
```

This asks for the requested model's server-defined default fallback configuration. The setting does not promise a retry in every case, because some models don't support fallbacks. On such a model, a request with `"default"` runs on the requested model alone, so a declined request stays declined. Dmitri's library still needs to handle a decline.